**Selectors and waits in the webapp-testing best practices**

The best practices list in Anthropic's webapp-testing skill includes two recommendations on how Claude's Playwright scripts find elements and pause. Selectors, which identify elements on a page, should be descriptive: `text=`, `role=`, CSS selectors or IDs. Scripts should also add appropriate waits, and the skill names two calls for that, `page.wait_for_selector()` and `page.wait_for_timeout()`.